A shutdown runbook at a laundry-delivery startup has three lines: retire the routing agent, switch off its schedule, remove its stored secrets. After a test of the runbook, a routing job is still active and still working.

None of those steps ends work in progress on Claude Managed Agents (beta). Archiving an agent does not stop its running sessions. Pausing or archiving a deployment affects scheduled runs, and sessions already running keep going. Archiving or deleting a vault or credential takes the secret away from running sessions, possibly after a delay, and the sessions themselves continue.

The runbook needs a line at the top: send `user.interrupt` by itself to each running session. That event stops the model response immediately, though a running tool call can complete first. If workflow runs are open, also send a `user.message` asking the agent to stop them.